`Voice stream error: WebSocket upgrade rejected with HTTP <status>`, the Claude Code voice dictation message for a server refusing the connection, was not shown by native builds of v2.1.229 through v2.1.231. On those versions Claude Code went on recording after the rejection, and the footer in hold mode (record while a key is held) continued to display `listening…`. Once you stopped recording, it reported `Voice connection failed`.